**How the Receipts plugin reads its data**

Receipts, the Claude Code plugin that generates a personal impact report, reads everything locally. It uses file I/O and read-only `git`, and it makes no network calls. The data it works from is the user's own session history, which is already on disk and matches this path pattern:

```
~/.claude/projects/**/*.jsonl
```